**Q: Can the initiating-coverage skill just hand me the finished report as markdown?**

No. Step 6 of Task 5 (Report Assembly) in the initiating-coverage skill, from Anthropic's financial-services repository, says: "Create actual DOCX file, NOT markdown." Assembly begins with Phase A, which builds the structure in four steps. Claude creates the DOCX document, sets up professional styling covering fonts, headers and footers, creates Page 1 for the Investment Summary, and adds a placeholder for the Table of Contents. Page 1 is set up at this stage, but the Investment Summary text is written last, after all the analysis is complete.